**Pairing Session: Finishing a Half-Written Tool Runner Program in Go**

Dana and Idris are completing a program that uses the beta tool runner of the Anthropic Go SDK, which loops through Claude's tool calls automatically.

**Idris:** I know the outline: define the tool with `toolrunner.NewBetaToolFromJSONSchema`, create the runner with `client.Beta.Messages.NewToolRunner`, then call `runner.RunToCompletion`. I was about to make my handler return a plain string.

**Dana:** It has to return a union type plus an error. It takes a context and your input struct, and text goes in `OfText`:

```go
func(ctx context.Context, input GetWeatherInput) (anthropic.BetaToolResultBlockParamContentUnion, error) {
    return anthropic.BetaToolResultBlockParamContentUnion{
        OfText: &anthropic.BetaTextBlockParam{
            Text: fmt.Sprintf("The weather in %s is sunny, 72°F", input.City),
        },
    }, nil
}
```

**Idris:** So `input.City` arrives already typed. Now the runner. I wrote `runner, err :=`.

**Dana:** Drop the `err`. Creating the tool can return an error, and so can `RunToCompletion`, but `NewToolRunner` gives back just the runner.

**Idris:** And where does the model go?

**Dana:** Nested, together with `MaxTokens` and `Messages`:

```go
runner := client.Beta.Messages.NewToolRunner(
    []anthropic.BetaTool{weatherTool},
    anthropic.BetaToolRunnerParams{
        BetaMessageNewParams: anthropic.BetaMessageNewParams{
            Model:     "claude-opus-5-6",
            MaxTokens: 16000,
            Messages: []anthropic.BetaMessageParam{
                anthropic.NewBetaUserMessage(anthropic.NewBetaTextBlock("What's the weather in Paris?")),
            },
        },
        MaxIterations: 5,
    },
)
```

`MaxIterations` is a sibling of `BetaMessageNewParams`, so keep it outside the inner braces.

**Idris:** Every name there contains `Beta`.

**Dana:** The runner uses Beta-namespace types from start to finish. That includes the reply: when you switch on `block.AsAny().(type)` for each content block, write `case anthropic.BetaTextBlock`, not `TextBlock`.